An editor at a children's storytelling app hears that the bedtime stories Claude writes for the product may be marked as AI-generated. He worries that the marking will make sentences clumsy or shift what a story says, and he asks the app's developer to budget for an extra rewriting pass to repair any damage.

The marking he heard about is Anthropic's text watermark, carried by text that supported Claude models generate. It doesn't change the meaning of the output, it doesn't change the quality, and it doesn't change the readability. The developer can therefore leave out a rewriting pass meant to compensate for the watermark. Nothing in the app's Claude API requests or response handling has to be adjusted for it either, unless the team relies on the watermark and sets `temperature`, `top_p`, or `top_k`.